`client.beta.memory_stores.memories.delete` in the Python SDK removes a memory, one text file, from a Claude Managed Agents memory store (public beta). Deletion counts as a mutation, so it records a memory version, an immutable snapshot whose `operation` is `"deleted"`.

```python
client.beta.memory_stores.memories.delete(mem.id, memory_store_id=store.id)
```

The form shown names the memory by ID and the store by keyword. Supplying `expected_content_sha256` as well turns the request into a conditional delete.